**Diagnosis codes and procedure codes in Claude for Healthcare**

Diagnosis coding and procedure coding go to separate skills in Claude for Healthcare, Anthropic's experimental plugin in the anthropics/healthcare GitHub repository. Someone who needs ICD-10-CM diagnosis codes uses the skill called `icd10-cm`. Someone who needs procedure codes from the CPT or HCPCS Level II code sets uses its sibling, whose name is `procedure-coding`. Neither is validated for clinical use, a condition that covers the whole plugin.